Someone who isn't studying for law school classes or the bar should learn that a plugin is the wrong fit before answering any setup questions. In Anthropic's claude-for-legal repository, the law-student plugin says so at the very start: Claude is instructed to show a brief preamble, held to 3-4 short lines, which states that `law-student` serves law students preparing for class or the bar and asks "Not your area?", pointing to `/legal-builder-hub:related-skills-surfacer`. That instruction is part of the plugin's `cold-start-interview` skill.